The system prompt of a Claude-powered fitness coaching app has swollen over many tuning rounds. Lines such as "be thoughtful" and "always aim for quality" now surround the few instructions that define a workout plan. The developer only ever added text and never reviewed what had collected.

This buildup is a known failure in hill-climbing, the loop of changing an app and rerunning a fixed eval. Prompts grow a sediment of vague, unfalsifiable advice, meaning advice that no result could show was followed or ignored. It costs tokens, and it dilutes the instructions that matter.

The countermeasure is a de-fluff pass, a cleanup that strips such advice out, performed every round. For the coaching app, she rereads the prompt each round and removes lines like those two, so the specific instructions about workout plans are not buried under general encouragement.